# How to list changes to Claude Code Review and Claude Approvals settings

The Claude Compliance API filters its feed with the `activity_types[]` query parameter, which cannot be combined with `exclude_activity_types[]`.

**1. Request a type.**

```http
GET /v1/compliance/activities?activity_types[]=claude_code_review_config_updated
```

The parameter takes an array, so it can also hold `claude_code_review_repository_added`, `claude_code_review_promo_enrolled` and `claude_code_approvals_org_settings_updated`.

**2. Page until `has_more` is `false`.** A page can hold fewer than `limit` activities while more remain.

**3. Read each activity by its `type`.**

- `claude_code_review_config_updated`: Claude Code Review configuration was enabled or disabled for an organization, as the required `enabled` boolean shows. It may also include `environment_id`, `model`, `per_review_limit_usd`, `repo_monthly_limit_usd_cents`, `review_level`, `verification_enabled` and `show_tips`, the switch for tip-style pull-request comments.
- `claude_code_review_repository_added`: a repository joined the organization-level Code Review configuration. `repo_owner` and `repo_name` identify it.
- `claude_code_review_promo_enrolled`: an organization admin signed the organization up for a Code Review promotion, such as by claiming promotional credits. `promo_id` is always there. The optional `expires_at` date-time gives the end of the promotional access or credits.
- `claude_code_approvals_org_settings_updated`: Claude Approvals was set on or off for the whole Claude organization.

**4. Interpret the Approvals `enabled` value carefully.** True is permission, not proof that Approvals runs everywhere. It can run in repositories that have a policy file, unless it is turned off for that repository or its GitHub organization. False blocks it across the Claude organization, and merging a policy file afterwards does not turn it on.